A scheduling-service developer loops over incoming agent jobs in her own code so that she can log each one before serving it. Until now she has copied the job's IDs into environment variables so that the serving code could read them back.

That detour is unnecessary. In the Anthropic TypeScript SDK, the beta self-hosted worker's `handleItem`, which serves one already-claimed work item for a managed-agents session, also accepts explicit values:

```ts
await client.beta.environments.work.worker({ workdir: '/workspace', tools }).handleItem({
  workId: work.id,
  environmentId: work.environment_id,
  sessionId: work.data.id,
  environmentKey: process.env.ANTHROPIC_ENVIRONMENT_KEY!,
  workSecret: work.secret ?? undefined,
});
```

The `work` object is an item yielded by `client.beta.environments.work.poller(...)`, and `tools` holds her tools. The poller normally stops an item when the loop body returns, and `handleItem` stops the item as well. When she iterates the poller herself and passes items to `handleItem`, she therefore uses `autoStop: false`.